**My understanding is that the BigID plugin for Claude puts leaked passwords and keys at the top when it sorts security cases. True?**

That's correct for the `bigid-security-posture` skill. This skill in the BigID plugin triages BigID DSPM security cases, and it ranks credential exposure above everything else. Its description spells out credential exposure as passwords, tokens, keys and secrets, so cases of that kind come ahead of all other cases in the triage. The skill is meant for times when a user asks about security posture or about DSPM cases.